Defensive Constrained Offering and Offensive Constrained Offering are the two kinds of Constrained Offering defined in the Anthropic Cyber Defender Program Requirements (version 1.0, effective November 16, 2026). The defensive kind makes a Program Model available at the Defense Access tier. The offensive kind makes it available above that tier, at Red Team Access or Specialized Access. Each Program Offering's tier is stated in its Offering Approval. Offensive Constrained Offerings face additional requirements that depend on the product, which Anthropic provides in writing before issuing an Offering Approval and which the customer must meet and maintain.